# Decision Guide: Which Fix Does a Zoom Windows SDK Build Error Need?

The Zoom plugin in Anthropic's knowledge-work-plugins repository tells developers of Zoom Meeting SDK apps for Windows to check four stages in sequence: compilation, authentication, meeting join and video capture. Troubleshooting goes to whichever stage fails first. This guide covers the first stage, where the Visual Studio message decides the next move.

**If the error is `C2061: syntax error: identifier 'uint32_t'`,** look at include order. The plugin's checklist wants `#include <windows.h>` as the first include in every file and `#include <cstdint>` directly below it.

**If the error is `C2259` with "cannot instantiate abstract class",** an event listener class is missing pure virtual methods, which are interface methods that the derived class has to implement. `IAuthServiceEvent` has 6 and `IMeetingServiceEvent` has 9. Methods within `#if defined(WIN32)` count too. The compiler's note can name the missing member, for example `IAuthServiceEvent::onNotificationServiceStatus`.

**If the error is `LNK2019: unresolved external symbol` or `Cannot open file 'sdk.lib'`,** the fix lies in the linker settings. In the project's Properties, with All Configurations and the x64 platform selected, two entries are needed:

- `$(SolutionDir)SDK\x64\lib` in Linker → General → Additional Library Directories
- `sdk.lib` in Linker → Input → Additional Dependencies

**If the code compiles,** move to the next question, whether authentication succeeds. After that come the meeting join and then video capture.